The evaluation at the landscaping firm is over, and its developer types `terraform destroy` to clear away the quickstart agent and sandbox. Terraform halts with an error.

Deletion protection is the cause. The Anthropic Terraform provider (beta) turns it on by default, and destroy stops until it is switched off. Removal takes two steps. First, add one argument to both resource blocks:

```hcl
resource "anthropic_beta_environment" "sandbox" {
  # existing arguments stay
  deletion_protection = false
}

resource "anthropic_beta_agent" "assistant" {
  # existing arguments stay
  deletion_protection = false
}
```

That edit has to be applied before the destroy:

```bash
terraform apply
terraform destroy
```

The two Claude Managed Agents resources meet different ends. The environment, the cloud container where the agent's tools ran, is deleted. The agent is archived.